At a small design-software startup, the founder pasted the company's model provider key into a shared note so that all twelve developers could run Claude Code. Copies of that key now live on twelve laptops, and she wants them gone.

Routing Claude Code through an LLM gateway changes who holds what. The gateway is a service that the organization runs between Claude Code and the provider. The provider key stays server-side on the gateway, which uses it to authenticate the requests it forwards, and developers hold gateway credentials instead.

She deploys the gateway following its own documentation and gives it the provider credential. She then issues each developer a gateway credential and distributes it together with the gateway's base URL, which Claude Code reads from `ANTHROPIC_BASE_URL`. No developer needs the provider key after that.